**Claude clearly used a tool, yet my hook endpoint got no `tool_call` request. Dropped delivery?**

Not necessarily. Inference hooks (Claude Enterprise only) don't promise that each tool call is listed. Some calls might be omitted from the tool call frame, the request that shows your AI security server the calls Claude produced. If every call in a response is of the omitted kind, Anthropic sends no tool call frame for that response.

You may also see frames you didn't expect. Code that Claude runs in the code execution tool can call tools itself. Those calls come to your server in separate tool call frames, and they arrive before the calls run.